**Q: I installed Claude for Desktop ages ago and haven't touched it since. I just finished my first little MCP weather server in Java. The copy I have should be fine for trying it out, right?**

Update it first. Testing a local Model Context Protocol (MCP) server with Claude for Desktop calls for the app to be installed and on its latest version, so an existing installation should be brought up to date before you begin. Anyone who doesn't have the app yet can get the latest version at https://claude.ai/download.

Claude for Desktop acts as the MCP host here, meaning the application that launches your server and connects to it. Once the app is current, add your server under the `mcpServers` key of `claude_desktop_config.json`, save the file, and restart Claude for Desktop.